A lending manager at a credit union wants AI to help approve loans. He knows he will later be asked exactly why a given applicant was accepted or turned down, and he needs an answer he can trace.

His case falls under what Anthropic's "Building Effective AI Agents" guide calls high control requirements, a group covering regulatory compliance, financial transactions and safety-critical operations. The guide recommends starting with single agents or with sequential workflows, in which steps run in a defined order. Explaining a decision to auditors, regulators or executives calls for predictable, traceable behavior.

The guide uses loans as its own illustration: a single agent handling loan approvals with clear decision criteria is far easier to audit than a multi-agent system in which three different AI models collaborated on the recommendation. The manager's starting point is therefore one agent with clear criteria.